Working Group (WG) Leads and Interest Group (IG) Facilitators in the Model Context Protocol project have authority over their group's operations, but that authority does not extend to spec approval. A Lead or Facilitator who lacks Maintainer status works with Maintainers for merge decisions. Time spent in either role is considered valuable for advancement to Maintainer. These limits are set by SEP-2148, the MCP Contributor Ladder, created on 2026-01-15 and preserved in Final status as a historical record.